Amara runs sales and service at a solar installation firm. Two questions come up every Friday: who left contact details with the chatbots and deserves a call back, and which of the firm's bots is leaving people unhappy or pushing too many chats to staff?

Both answers sit in her Chatbase workspace, and the Chatbase MCP server lets Claude reach them. For leads, Claude can read the leads and customer data that Chatbase agents collect, intended for follow-up in a CRM, the system where the sales team tracks contacts. For performance, Claude can see analytics per agent covering conversations, sentiment, escalations and ratings; the server lists a tool named `chatbase_get_agent_analytics`. Amara can ask Claude for the new leads to work through and for a comparison of escalations and ratings across her agents.